`content` on a `user.message` event in Claude Managed Agents (beta) is an array of content blocks. A content block is an object with a `type`; a text block has `type: "text"` and holds its words in a `text` field. With the TypeScript SDK, an event asking for a review looks like this:

```typescript
{
  type: "user.message",
  content: [{ type: "text", text: "Review the auth module" }],
}
```

The event is placed in the `events` array passed to `client.beta.sessions.events.send()` after the session ID.